**What can it change in production?**

A security reviewer, Ingrid, is asked to sign off on an AI assistant for the incident channel. Her question is whether it could alter the systems it monitors.

The Access posture part of the `STACK.md` template in Anthropic's On-Call Kit (anthropics/oncall-kit) addresses this. A binding is the link between a capability, such as `logs` or `code`, and a real tool connection. The template states: "All bindings are read-only, always." The kit does not support write credentials to monitored systems. The only outbound action a binding may carry is sending a page via the `pager` capability.

One exception is permitted, the opt-in alert-editor extension, which lets the `metrics`/alerting binding carry an additive-only rule-creation credential if `ONCALL.md` records it. Ingrid should check `ONCALL.md` for that extension when she reviews the bindings.